**Discarding a plugin draft that was never submitted**

A developer may start a plugin submission for Anthropic's directory in the developer portal and decide not to send it. That unsent entry is a draft, and it can be cleared from the developer's list. Go to claude.ai/directory/manage, choose the plugin under **Submissions**, and on its page select **Delete draft**. The portal shows this control because the submission never got past the draft stage.